`az identity federated-credential create` adds a federated credential to a user-assigned managed identity, a required step for Entra Workload Identity on AKS when pods call the Claude API. The credential trusts the cluster's OIDC issuer, whose URL is stored here in `AKS_OIDC_ISSUER`, for one specific Kubernetes service account. The subject has the form `system:serviceaccount:<namespace>:<service-account>`.

```bash
az identity federated-credential create \
  --resource-group <RESOURCE_GROUP> \
  --identity-name claude-inference-identity \
  --name claude-inference-aks \
  --issuer "$AKS_OIDC_ISSUER" \
  --subject system:serviceaccount:inference:claude-inference \
  --audience api://AzureADTokenExchange
```